**Q: New to Matt Pocock's Skills. Which command pokes holes in a decision, and which one is for writing code test-first?**

Use `/grill-me` for the decision and `/tdd` for the testing workflow. In the Matt Pocock's Skills plugin from the Claude marketplace, `/grill-me` stress-tests a decision. The plugin calls this practice grilling, and it is intended to examine your thinking before code is written. The `/tdd` skill runs test-driven development, which the plugin's listing describes as working in red-green-refactor loops. The two target different problems with AI agents: grilling is the listed remedy for misalignment, and TDD is one of the listed remedies for non-functional code.